A stored project file ID can stop working in Anthropic's Compliance API while the file itself is intact. Saving the file replaces its ID, and the outdated one usually produces a 404 reading `No file is found with the provided id.` Before treating the file as deleted, call `GET /v1/compliance/apps/projects/{project_id}/attachments` and take the up-to-date ID from the list. This change-on-save behavior belongs to IDs of the form `claude_proj_file_...`.